# Getting an unpublished plugin into claude.ai

An operations analyst named Hana has written a folder of skills and a manifest for her team's weekly reporting routine. She wants to see how this Claude plugin behaves in the browser and in Cowork before anyone else touches it.

The way to test a plugin on claude.ai and in Cowork is to upload it to her own account:

1. Zip the plugin folder.
2. In claude.ai, open her plugins page at https://claude.ai/customize/plugins/yours.
3. Select **Add > Upload plugin** and choose the zip.

The plugin then appears on Hana's own account, ready for her to check its skills, connector and agents. One thing to look for before zipping: a top-level `bin/` directory in the plugin stops claude.ai and Cowork from installing it at all.